With two documents in one message, citations are enabled twice, because the Claude API C# SDK turns them on document by document. A citation links part of the response to the passage it relies on. Each document block that should be citable gets its own `CitationsConfigParam` with `Enabled = true`, assigned to the block's `Citations` property.

```csharp
new DocumentBlockParam
{
    Source = new PlainTextSource("The museum closes on Mondays."),
    Title = "Hours",
    Citations = new CitationsConfigParam { Enabled = true },
},
new DocumentBlockParam
{
    Source = new PlainTextSource("Children enter free."),
    Title = "Tickets",
    Citations = new CitationsConfigParam { Enabled = true },
},
```